Two consequences follow when a Claude Tag Bundle drops a repository that a wildcard such as `acme-labs/*` covered. The repositories you list in place of the wildcard count as newly added, and organizations with restricted changes are not able to add them. The list also stops including repositories that Claude's GitHub App reaches in the future. Both come from the required method: swap the `owner/*` entry for the repositories to keep. The Claude Tag API is in beta for Claude Enterprise organizations only.